A trucking company's sync job sized its summary column at 500 characters, matching the limit on an uploaded plugin manifest. One night an insert failed because the text was too long. The Claude Enterprise Plugins API can return a plugin `description` that does not come from the manifest: it can be the full `description` of one of the plugin's skills. In that case it can run past the 500 characters an uploaded manifest allows. It can also differ from `.claude-plugin/plugin.json` in the files downloaded through `GET /v1/organizations/plugins/{plugin_id}/versions/{version}/content`. The job should store the field in a column without that cap, or shorten it deliberately, and accept `null` when no description is declared. Code that needs the manifest's exact wording should read it from the downloaded files.